**I worked out the noise in my Claude eval, but I have no idea whether the number is good or bad. What should I compare it with?**

Put the noise floor (the half-width of the paired-difference 95% confidence interval on your metric) next to two quantities. The first is headroom, which is the ceiling minus the baseline score. The second is the smallest improvement you would actually ship on.

If the noise floor exceeds either one, the eval lacks the resolution for your decision and needs more signal. For example, a noise floor of ±7 points is too coarse if you would ship on a 3-point gain. It is also too coarse if the baseline sits only 5 points below the ceiling. State this plainly, with the numbers, before more runs are paid for.